**Fountain and the Frontline Operating System**

Fountain is a frontline workforce management platform. Anthropic's customer case study for the Claude Platform lists it as a small company in the recruiting industry, located in North America. Its subject is the frontline workforce of sectors such as retail, logistics, hospitality and healthcare, where, according to the case study, traditional hiring processes struggle with the volume and speed required and manual tasks consume massive HR resources.

Salim Jernite, Fountain's Chief Product Officer, described the starting point this way: "Fountain set out to reduce the manual effort required to screen, onboard, and support high volumes of frontline workers." The tasks that the company wanted to automate were tedious but, in his words, "too nuanced for rules-based systems". He named three: evaluating candidate fit, interpreting worker feedback and resolving support issues. The automation also had to ensure compliance and accuracy.

To address this, Fountain partnered with Anthropic to co-create what the case study calls an industry-first, AI-native Frontline Operating System. Claude powers the platform through three key capabilities:

- Fountain Copilot, the orchestration agent that users direct in natural language
- AI Recruiter, which applicants can speak with during screening
- Agent Studio, where customers build and test agents of their own

Clear and Sweetgreen are among the Fountain customers named in the case study. Through the collaboration, these companies and others can apply Claude to three parts of the frontline worker lifecycle: automating high-volume hiring, streamlining onboarding and improving retention.